# Sizing the proxy before file bytes arrive

A video production company has an upload-screening service behind a reverse proxy. It has handled only file metadata so far, and the operator wants a body limit to configure before whole files start arriving.

The service is an AI security server for Inference hooks, available to Claude Enterprise organizations, and it receives file frames through file checks (beta). A frame is the request that Anthropic posts for an allow or deny verdict. No frame of any kind exceeds 64 MiB. Requests aren't compressed, so compression won't shrink what reaches the proxy.

Before an Owner turns on **Send file content**, one of two things has to be true:

1. The server accepts request bodies up to 64 MiB.
2. An Owner has lowered **Largest file size (MB)** enough that file frames stay under what the server accepts.

For the first option, the operator raises the limit on both the proxy and the application.